**Q: TypeScript Agent SDK: final message type? Possible subtypes?**

The final result message is `SDKResultMessage`, identified by `type: "result"`. It is a union of two shapes, called arms, and `subtype` tells you which one you have. The success arm has `subtype: "success"`. The error arm has one of four subtypes:

- `"error_max_turns"`
- `"error_during_execution"`
- `"error_max_budget_usd"`
- `"error_max_structured_output_retries"`

The two arms have different fields, so narrow on `subtype` before reading anything specific to one of them:

```typescript
if (message.type === "result") {
  if (message.subtype === "success") {
    console.log(message.result);
  } else {
    console.error(message.subtype, message.errors);
  }
}
```

Check `is_error` too, because a result with `subtype: "success"` can have `is_error: true` when the turn ended in an error such as a failed API request.